# Design note: the two halves of an MCP tunnel certificate check

A server certificate that you issue for a Claude Enterprise MCP tunnel has to satisfy two separate conditions. The tunnel must trust the certificate authority (CA) behind it, and the certificate itself must be sound. The check is done before deployment because the proxy can't detect a certificate that the tunnel doesn't trust. With such a certificate in place, the tunnel stack appears healthy and each request fails.

## Half one: the CA's status on the tunnel

The OpenSSL commands compare only local files, so they can't show whether your CA is active. A fingerprint links the local file to the tunnel. From the directory that holds `ca.crt`, print the SHA-256 value:

```bash
openssl x509 -in ca.crt -noout -fingerprint -sha256 | cut -d= -f2 | tr -d : | tr A-F a-f
```

An Owner then looks for it under **Certificates** on the tunnel's page. A CA that was never added must be added, and one that was revoked or has expired must be replaced. The only reason to skip this half is that you added the CA earlier in the same task.

## Half two: the local files

The OpenSSL 3 check of `ca.crt`, `tls.crt` and `tls.key` yields three results, and a pass needs every one:

| Property | Passing result |
|---|---|
| Trust | `openssl verify` prints `tls.crt: OK` |
| Hostnames | The `subjectAltName` extension lists each route's hostname, or the wildcard for the tunnel domain, as a `DNS:` entry |
| Key | The comparison of the public keys from `tls.crt` and `tls.key` prints `key matches` with no passphrase prompt |

When a result is missing, compare both the CA certificate and the server certificate with the certificate requirements, then issue a server certificate that passes.